**Why Claude Code may still request the 1M window after 1M context is disabled**

Setting `CLAUDE_CODE_DISABLE_1M_CONTEXT=1` normally holds a Claude Code session to 200K, but requests can still ask the API for the 1M window while no compaction happens at 200K. Claude Code then shows its warning that the 200K limit isn't enforced. One cause to check is a beta request that applies on models accepting it: a `context-1m` beta passed with the `--betas` flag or listed in `ANTHROPIC_BETAS`.